**Questions and answers: MongoDB Atlas as a managed agent's system of record**

*Does Claude Managed Agents need a built-in MongoDB connector before an agent can use Atlas?*
No platform-level integration is required. The Claude Cookbook recipe "Fraud Review Agent with MongoDB Atlas and Claude Managed Agents" (June 22, 2026) relies on patterns that are standard in Managed Agents, namely custom tools and MCP toolsets. With those, Atlas serves three roles for the hosted agent: retrieval engine, graph store and system of record.

*Where do the agent's decisions end up?*
They go into the cluster the agent retrieves from. The fraud-review agent records each decision there, together with an append-only audit trail. One Atlas cluster is therefore both the system of record and the audit backbone, with no separate store for the history.

*Managed Agents already offers memory features. Is the cluster a substitute for them?*
It is a different thing. The platform manages its memory features natively. MongoDB, in this design, is the operational data store and retrieval engine, and the developer's application controls it. The recipe treats the two as complementary. A team that wants its verdicts and audit events held in a database under its own application's control would use the cluster for that purpose.

*Is any of this tied to fraud?*
Fraud review is only the worked example. The patterns do not depend on the vertical. Swap the collection and the tools, and the same arrangement works for a support agent, a research agent or an operations agent.